# Mapping notes: forwarding Access Transparency events to a SIEM

Existing SIEM integrations for the Compliance API keep working for Access Transparency, since its records of Anthropic personnel viewing covered content arrive on the same Activity Feed. These notes describe how to treat the fields when writing a mapping rule.

**Match condition.** Select activities whose `type` equals `"anthropic_access"`. Beyond the standard Activity fields, each one describes who accessed the content (`actor`, `accessor_department`), the reason (`reason_code`), the time (`accessed_at`), the content itself (`resource_details`) and its owner.

**Owner fields.** The organization is given in two formats, `organization_id` as a tagged ID (`org_...`) and `organization_uuid` as a UUID. The workspace pair is looser. `workspace_id` is a string or null, whereas `workspace_uuid` is missing from the event unless the access was scoped to a workspace. Neither should be a required column.

**User profile.** `user_profile_id` is a tagged string (`uprof_...`) naming the user profile under which the accessed or preserved content was created. Content created without a user profile produces an event without the field.

**Parent.** `resource_details.parent` is intended for the identifier of the content's parent, such as the conversation that holds a message. Until resources with parents are supported it is `null` or omitted, so a rule that groups events by conversation through this field has nothing to work with yet.

**Verification.** Keep `transparency_log_leaf_index` as an optional integer. It gives the event's zero-based position in the organization's transparency log (beta) and is absent for an event with no leaf. A value of 0 is a real position and must not be treated as empty. Mark `workspace_uuid` as outside inclusion proofs, as it isn't a leaf field.